**Matching a credential failure to the moment it happens**

When placeholder secrets misbehave on self-hosted Claude Managed Agents, note when the failure occurs. If the server turns down the request that creates the environment variable credential, a field violates a rule that the server adds; that response identifies the field and has status `400`. If a sandbox command fails for one particular host, the egress gateway refused it because the host is missing from your list, which yields `403`. If all requests fail on a Kubernetes deployment, rewritten pod addresses are the likely cause, and the status is `503`.